A developer who works in both PHP and other languages knows that an empty field can show up in different ways, and she asks how one expected-result file can suit them all. The Anthropic SDK accumulator fixtures, in `fixtures/` of anthropics/anthropic-sdk-php, face this case: the files test the code that folds stream events into one message, and their README describes them as byte-identical across every Anthropic SDK.

Their tests check that the expected message in `<case>.json` is a deep subset of the accumulated message. In that matching, an expected `null` is a wildcard that matches any encoding of "no value". Three encodings count: JSON null, an absent key, or a language's zero value. When she sees `null` in an expected file, any of the three in the accumulated message satisfies it.